**PreToolUse and PermissionRequest compared**

Two Claude Code hook events, as described in Anthropic's December 11, 2025 article on configuring hooks, let a user's script approve or stop what Claude intends to do. They differ in their trigger and in the choices they offer.

| | PreToolUse | PermissionRequest |
|---|---|---|
| Fires | After Claude chooses a tool, before the tool executes | When Claude would normally show a permission dialog, before it appears |
| Script can | Approve, block, request user confirmation, or modify the parameters | Allow, deny, or still ask the user |

PreToolUse is, according to the article, the most commonly used hook, and a matcher such as `"Write"` filters which tools trigger it. The article recommends it for blocking dangerous Bash commands like `rm -rf` or force pushes, auto-approving safe repetitive operations to reduce prompt fatigue, validating file paths before writes to prevent accidental overwrites, and modifying tool inputs to inject project-specific defaults.

PermissionRequest suits decisions tied to the confirmation prompt. Suggested uses are auto-approving test commands run dozens of times per session, blocking write access to production configuration files, allowing reads on specific directories without prompts, and denying any command matching a dangerous pattern. Anthropic's example shows that a matcher can include arguments; it auto-approves any Bash command beginning with `npm test`:

```json
{
  "hooks": {
    "PermissionRequest": [
      {
        "matcher": "Bash(npm test*)",
        "hooks": [
          {
            "type": "command",
            "command": "/path/to/validate-test-command.sh"
          }
        ]
      }
    ]
  }
}
```